**Continuing a Claude Code session at its context limit**

Once a Claude Code session hits its context limit, the error itself tells the user how to keep working. Sometimes it offers a choice between `/compact` and `/clear`, and sometimes it names only `/clear`. The wording for the choice is `Context limit reached · /compact or /clear to continue`, while the single-command wording is `Context limit reached · /clear to continue`. Both belong to the request errors category.